A CFO is deciding whether to let her team work on the company's crypto ledger through Claude Code. Her worry is that an offhand remark about trying a different costing method could alter the books without anyone approving it.

The tres-cost-basis skill in the TRES Finance plugin has a guardrail for this, called "Confirm before writes." It tells Claude to always confirm with the user before executing any mutation, the GraphQL term for a write operation. The skill names the cases: a strategy change, a reevaluation, spec-ID rules (which pick the exact lot to dispose of), a bulk fiat edit, and triggering a calculation.

Some of these writes reach far. A bulk fiat edit can write values to many sub-transactions, and setting spec-ID rules replaces all existing rules for that outflow sub-transaction.